Two web addresses serve administrators of Claude, and the right one depends on what the organization is for. Someone managing an organization that builds with the Claude API goes to platform.claude.com/settings/organization, which is in the Claude Console and manages a Claude Console organization. Someone starting or running an organization whose members use Claude apps goes to claude.ai/admin-settings. That address opens Organization settings in claude.ai, the place for a Claude Enterprise organization.